**Where does an untouched Slack channel get its Claude behavior from?**

*Q: Nobody ever configured #design, yet Claude clearly follows some rules there. Where are they coming from?*

They are inherited. By default, a Slack channel takes its Claude Tag settings (whether Claude is on, its instructions, its model and so on) from two places above it: the Slack workspace that it belongs to, and your organization's Slack defaults. An organization owner sets those defaults in claude.ai.

If #design behaves the way you want, there is nothing to do. Leave a setting alone whenever the channel should follow the inherited value, and set it on the channel only when that channel needs something different. Channel-level changes can be made with the Claude Tag API, which is in beta and available to Claude Enterprise organizations only.